Customers of Yuki's project-tracking tool connect it to Claude and then paste in a page of instructions that she emailed separately, explaining how Claude should work with the tool. Many forget the second step.

A Claude plugin removes that step. Her integration is an MCP server, which gives Claude access to her product and shows up as a connector. Skills teach Claude how to use that server. Distributing the server inside a plugin bundles it with those skills, so people install both together. In this arrangement, the plugin's `.mcp.json` points at the server that Yuki builds and hosts, and the skills she includes carry the guidance she used to email. A plugin is one of three ways people add an MCP server to Claude, alongside a custom connector and the directory.